**Q: Why can't the sandbox in the CopilotKit finance assistant quickstart reach the network, and can I open it up?**

The restriction is deliberate. The chat endpoint has no auth, so setup provisions the Claude Managed Agent for what the README calls "a small blast radius". The environment's container is configured with `networking: limited` and an empty `allowed_hosts`, which leaves it with no outbound network. Bash and files still work, so the agent can do its calculations inside the container.

You can open it selectively. If your agent needs to reach specific APIs, add those hosts to `allowed_hosts` in `environments/financial-assistant.yaml`.